A florist's delivery-questions bot is being switched to Claude Opus 5 before a holiday rush. The developer changed the model name, left the rest of the request code alone, and plans to spend the day polishing prompt wording.

One leftover parameter outranks all of that wording: request code that sends `budget_tokens` to Claude Opus 5 gets a 400 error. Claude Code's `/claude-api prompt-audit` command, part of the Claude API skill, reads request code as well as prompts and can flag this. In an example run against a support-desk project, it reported 10 findings and listed this one first:

```text
1. budget_tokens returns a 400 on Opus 5 (support_agent.py:10). This code
   does not run against its own target model. Everything else here is
   quality; this one is an outage.
```

The florist's developer should check for `budget_tokens` before touching tone or phrasing.